**Can a fallback entry change `thinking` on a streamed retry?**

*Experienced with the Claude Go SDK, now helping a C# team. In Go our entries set `thinking` per fallback model. Will the same list work in `BetaRefusalFallbackHandler`?*

On streaming requests, no. A fallback entry is one item in the list of models that the client-side fallback middleware (beta) tries after a refusal, and it can carry other request fields. Python, Go, and PHP apply all of an entry's fields to a streamed retry. TypeScript, C#, Java, and Ruby apply only `model` and `speed`.

A `thinking` or `output_config` value on a C# entry therefore has no effect while streaming. The middleware also doesn't adjust settings for the fallback model, so an effort level that the model doesn't support returns that model's 400 error. For C# streams, confirm that every listed model accepts the request's settings.